Some marketing tasks need strong reasoning and instruction-following, others need speed, and others need memory. Those differing needs are served by a multi-model design in which an orchestration engine picks the best-fit model per task and per customer context, the approach Gradial took from the start. Anthropic's case study reports that the hardest jobs for Gradial combined precise handling of conditional instructions, governance held over long workflows, and authoring inside complex design systems, all at the same time.